**My connector has a Community listing in Claude's directory. That should be enough to get the Continue with Claude sign-up option, shouldn't it?**

It isn't. The beta feature that lets new users sign up for your application with their Claude account while adding your connector needs a Verified listing, and a Community listing doesn't qualify. Verification alone doesn't finish the job either, because the listing carries two more conditions. It must be published, so an unpublished one won't do, and it must have one server address. Get the connector onto a published, Verified listing with a single server address before counting on **Continue with Claude** sign-ups.